**Q: I assumed I could fetch the second batch of a role's permissions with `page=2`. How does paging really work on this Claude endpoint?**

`page` is not a page number here. List RBAC Role Permissions in the Claude API (beta, Claude Enterprise only) uses cursor pagination. Each response contains `data`, an array of `BetaRBACRolePermission` objects; `has_more`, a boolean telling you whether further results exist past this page; and `next_page`, an opaque string or null. Take the `next_page` value as given and send it as the optional `page` query parameter on your following request:

```bash
curl "https://api.anthropic.com/v1/organizations/rbac_roles/$RBAC_ROLE_ID/permissions?page=eyJjdXJzb3IiOiAicmJhY19yb2xlXzAxIn0" \
    -H 'anthropic-version: 2026-10-21' \
    -H "Authorization: Bearer $ANTHROPIC_API_KEY"
```

Omit `page` on the first call, and keep going while `has_more` is `true`.